Priya, a Tenant Admin at a public health department, clicked "Support" in the Claude for Government admin portal and expected a ticket form. What appeared was an article, and she assumed she had been sent to self-help reading with no way to contact Anthropic.

The article is the intended landing spot. In Claude for Government, the "Support" link opens a help center article that carries a messenger icon in its lower right corner. From there, Priya clicks "Send us a message," and that click initiates the support process with Anthropic. This prioritized path is open only to Claude for Government Desktop Org Admins and Tenant Admins. One caution applies when she starts typing: the Claude Help Center page about Claude for Government support is hosted outside the product's FedRAMP boundary, so she should not share sensitive information with Anthropic's AI support bot.